**My team keeps arguing over whether to build an agent or a workflow with Claude. Is there any Anthropic training that compares the two?**

Look at "Agents and workflows", a module in the Claude Academy course "Building with the Claude API". One of its lessons is titled Workflows vs agents. Before reaching it, the module teaches three kinds of workflow (parallelization, chaining and routing) and has two further lessons: agents and tools, and environment inspection. A quiz on Agents and Workflows follows, and this module is the last one before the course's Final Assessment.